**First time running Claude with a key from our own KMS. What monitoring would you set up around it?**

Use three layers.

First, subscribe an endpoint through organization webhooks (beta, Claude API) to two events. `external_key.failed` says that your key management service (KMS) keeps refusing Anthropic's use of the key. `external_key.recovered` says that the key worked again on a later use. The names say "external key" because that is the Admin API's term for a customer-managed encryption key (CMEK).

Second, alert on three Messages API errors: `cmek_key_disabled`, `cmek_key_network_blocked` and `cmek_key_unreachable`.

Third, catch up on missed events at a regular interval. Either webhook event might not arrive, so the pair shouldn't be your only signal.